PowerPoint, Google Slides and Keynote are the three programs with which one Claude marketplace plugin claims full compatibility for the decks it makes. Those decks include tables, charts and illustrations, and they export as native .pptx PowerPoint files. The starting point is the user's own description of the deck required. The plugin is Brightdeck, also called A.I. Slides by Brightdeck, and these claims come from its marketplace listing.